**Typing a tool result as `any` or `string`**

Accepting `any` or `string` as a return type and dealing with the unstructured output further downstream is the simple route for a Model Context Protocol (MCP) host that cannot derive a precise type for a tool. The situation comes up in programmatic tool calling ("code mode"), when the host generates typed sandbox functions from tool definitions. The underlying problem is properly solved by server authors, who can supply the optional `outputSchema` that the tool lacks.